A chief of staff supervises several assistants who write emails on behalf of senior leaders. The drafts rarely sound like the leaders themselves, and nobody has the hours to study old messages and write down each person's habits.

One customer quoted in Anthropic's announcement of Claude for Microsoft 365 described an approach to this problem: "We can instruct Claude to build a style guide from an executive's prior written communications so our EAs can draft their emails in their voice. That's high-leverage work the team would never have time to set up by hand." EAs are executive assistants. In the customer's description, Claude is instructed to build a style guide from what the executive has already written, and the EAs then use it to draft emails in that executive's voice.